Yearbooks for amateur sports leagues are drafted in long Claude requests. One draft reached the editor looking tidy, with no half-finished block, but the final chapters were missing. The developer's handler had treated an unfamiliar stop value as a finished answer.

The requests had Resumable Messages enabled, a beta of the Claude Messages API in which one turn can span several requests. Only such requests can end with `stop_reason: "server_timeout"`, which means the API ended the request at or before its server timeout.

The draft looked clean because `content` in this response holds only the complete blocks. It is still partial and should be treated as truncated. The handler needs its own `server_timeout` case that holds the draft back from the editor. When `stop_details.resumption` has the type `available`, that case can resume the turn with the token in that object.